**Q: What's the point of building an AI policy with Claude? Is it just a list of things our team isn't allowed to do?**

The aim is broader than a list of prohibitions. Claude Academy's "Generate an AI policy" use case sets out to help a nonprofit create, with Claude, a framework that does three things: it protects the organization's mission, respects its community, and enables its team to use AI responsibly and effectively. That third goal is about letting people use the tools well. It is reflected in the advice to show staff approved uses, like grant research and administrative tasks, before restrictions. The policy covers data privacy, appropriate use cases, staff guidelines and ethical considerations, tailored to the nonprofit's mission and beneficiary protection needs.